# Pull request description: add the Contract Reviewer agent (TypeScript)

## Summary

Creates a Claude Managed Agents (beta) agent on `claude-opus-5-6` that can start workflow runs. A workflow run is a program, written by the agent and carried out by the server in the background, that runs many agents in phases and combines their results.

```typescript
const agent = await client.beta.agents.create({
  name: "Contract Reviewer",
  model: "claude-opus-5-6",
  system: "You review contracts. When you're asked to review more than a few contracts, start a workflow run that reads them in parallel and combines the findings. Review one or two contracts yourself, without a run.",
  tools: [{
    type: "agent_toolset_20260401",
    default_config: { permission_policy: { type: "auto" } },
    configs: [{ name: "web_fetch", enabled: false }, { name: "web_search", enabled: false }],
  }],
  multiagent: { type: "multiagent_20261001", workflows: { type: "enabled" } },
});
```

## Notes for reviewers

- **`multiagent` sits beside `name`, `model`, `system` and `tools`.** That one property switches dynamic workflows on.
- **`workflows: { type: "enabled" }` is deliberate.** The `multiagent_20261001` type enables workflows by default, but the recommended configuration writes the member out. Please don't trim it as redundant.
- **The prompt has two instructions, and both matter.** One names the trigger for a run (more than a few contracts). The other names the small jobs the agent handles alone (one or two contracts).
- **Tools.** The toolset uses the `auto` permission policy, with `web_fetch` and `web_search` turned off.

## Cost

Each agent that takes part in a run spends tokens, so sessions for this agent need a budget. The budget's amount is counted in cents, which makes "500" a $5 budget.

## Compatibility

The TypeScript SDK release must include the types for this block (`BetaManagedAgentsMultiagent20261001Params`). The type isn't accepted on Amazon Bedrock, where only `coordinator` is.